A possible early-retirement package at Casey's firm, a new grandchild and Jordan's anxiety about market headlines are the personal cues in the fictional Miller demo, and each one carries a citation showing where it came from. For a real client, the demo says, such cues are drawn from Zocks meeting notes and from notes fields in the CRM. The `/pre-meeting` skill of Anthropic's Claude for Financial Advisors plugin groups them under Relationship Signals.